**Copying a create call to write an update? Move the vault ID**

Reusing the code that added an MCP credential to a Claude Managed Agents vault (beta) needs care when the goal becomes rotation. On creation, the Anthropic Java SDK call reads `credentials().create(vault.id(), params)`, with the vault ID first. For rotation, the credential's ID fills that slot, and the vault ID moves into the request through `CredentialUpdateParams.builder().vaultId(...)`.

```java
var updateParams = CredentialUpdateParams.builder()
    .vaultId(vault.id())
    .auth(newAuth) // BetaManagedAgentsMcpOAuthUpdateParams
    .build();
client.beta().vaults().credentials().update(credential.id(), updateParams);
```